An engineering manager whose team reaches Claude through Amazon Bedrock is estimating token usage. His developers let Claude Code work through long tasks with automated review of each action, and he wants to know whether that review is counted.

It is. In auto mode, a classifier model reviews actions instead of the user, and Claude Code's own classifier requests count toward token usage on Enterprise plans. They also count on accounts that use the Claude API, Claude Platform on AWS, Amazon Bedrock, Google Cloud's Agent Platform, or Microsoft Foundry. His Bedrock estimate should include them.

Subscription plans work differently. On Pro, Max, Ultra, and Team plans, some of Claude Code's own classifier requests can count toward usage limits. A developer on one of those plans can reduce this by updating to the latest version of Claude Code.